**Q: I'm writing a parser for mouse actions from the computer toolset in the Claude API's beta Messages endpoint. Does every mouse action come back in its own format?**

No, they share one shape. `BetaComputerLeftClickToolUseBlock`, `BetaComputerLeftMouseDownToolUseBlock`, `BetaComputerLeftMouseUpToolUseBlock`, `BetaComputerMiddleClickToolUseBlock` and `BetaComputerMouseMoveToolUseBlock` all carry the same fields:

- `type`, which is `"tool_use"` (also its default)
- `id`, a string matching `^[a-zA-Z0-9_-]+$`
- `input`, specific to the action
- `name`, the action itself
- `toolset_name`, which is `"computer"`
- `caller`, which is optional

A `mouse_move` block with made-up values looks like this:

```json
{
  "type": "tool_use",
  "id": "example_id-1",
  "input": { "coordinate": [640, 360] },
  "name": "mouse_move",
  "toolset_name": "computer"
}
```

Your parser can branch on `name` and read `input` accordingly.